**An operations analyst is tired of building the same three files by hand**

Every month, Priya assembles a spreadsheet, a slide deck and a PDF summary, copying numbers between them. She has used Claude.ai to create and edit documents and wants to know how to get that ability into her own Python scripts.

The feature she has been using is Claude Skills: packages of instructions, executable code and resources that give Claude specialized capabilities. These same Skills power Claude's file creation capabilities, which let Claude create and edit documents directly in Claude.ai.

Her starting point is the Claude Cookbook tutorial "Introduction to Claude Skills," published October 14, 2025. It teaches how to use Skills to create professional documents, analyze data and automate business workflows with Excel, PowerPoint and PDF generation. It covers setup, the concepts, discovering available Skills, a quick start for each of those three formats, and troubleshooting.